**Hosts to allow before Claude Code developers sign in to Microsoft Foundry**

Two hosts matter for developers who sign in to Microsoft Foundry from Claude Code. The first, `login.microsoftonline.com`, has to be reachable from the terminal and from the browser. The second, `microsoft.com`, is needed by the browser only, and only if the Enterprise Admin Console's **Entra ID sign-in flow** is `device-code` or has no value. Each developer also needs a Microsoft Entra ID account with access to the organization's Foundry resource. These are the requirements of in-app Entra ID sign-in, which Claude Code supports from version 2.1.345.